When a task calls for a browser and Claude Code can't detect the Claude in Chrome extension, it offers a way to install it. To carry on without browser tools and leave room for another offer in a later session, choose **Not now**. To end the offers for future sessions, choose **Don't ask again**. The remaining option is **Install extension**. These three choices make up the prompt titled "Claude wants to use your browser".